**`.finalMessage()`, `.finalText()` and `.done()` on `MessageStream`**

These three methods return promises on the `MessageStream` that `anthropic.messages.stream()` creates in the Anthropic TypeScript SDK. `await .finalMessage()` resolves with the last message received from the API and throws if no such message exists. `await .finalText()` resolves with the text of the last message received from the API. `await .done()` is an empty promise, which resolves when the stream is done.

```ts
import Anthropic from '@anthropic-ai/sdk';

const anthropic = new Anthropic();

const stream = anthropic.messages.stream({
  model: 'claude-sonnet-5-6',
  max_tokens: 1024,
  messages: [{ role: 'user', content: 'What are the first 3 prime numbers?' }],
});

await stream.done();
const message = await stream.finalMessage();
const text = await stream.finalText();
```